**Briefing: why `bump-plugin-shas` runs without a bot**

*The problem.* GitHub has a recursion guard: a pull request opened with the default `GITHUB_TOKEN` does not trigger `on: pull_request` workflows. An automated pull request that updates plugin pins would therefore not start those checks.

*The decision.* `bump-plugin-shas`, the action in anthropics/claude-plugins-community that updates the pinned commit SHAs of external plugin marketplace entries, does not use a GitHub App to work around the guard. It runs the validation inline, before the pull request is opened, so the bump workflow run is itself the CI evidence.

*What the inline check is.* Each stale entry, meaning one whose pin lags its upstream target, is cloned at the new SHA and tested with `claude plugin validate`. Step 30 of the `validate-plugins` action would run the same check. At most `max-bumps` entries are processed, 20 per run by default. A passing entry is written to `marketplace.json`, while a failing one is skipped and appears in the run summary.

*What reviewers see.* There is one pull request, opened or updated, which carries all the passing bumps. The commits are pushed to the branch named by `pr-branch` (`bump/plugin-shas` by default), and `base-branch` falls back to the repository's default branch. The body links to the workflow run that performed the validation.

*What it requires.* The consuming workflow declares only these permissions:

```yaml
permissions:
  contents: write
  pull-requests: write
```

No app install is needed, and no secret other than the default token, which is what `github-token` uses through its default of `${{ github.token }}`.